**Since moving to Claude Code 2.1.332, some of our OpenTelemetry `tool_input` values show just a length where the message text used to be. Is something broken?**

Nothing is broken; this is a listed change in Claude Code 2.1.332. For text sent through the SendUserMessage tool or Cowork's message tool, the OpenTelemetry `tool_input` field now shows only the length of that text. The exception is when response logging is on, which you enable with an environment variable:

```bash
OTEL_LOG_ASSISTANT_RESPONSES=1
```

Without that setting, expect the length alone for those two tools. The 2.1.332 changelog entry names only SendUserMessage and Cowork's message tool as affected.